Faster answers that turn out worse are a result that two Claude Platform latency resources guard against. One keeps watch on quality by confirming that it remains above a threshold; this is the Claude Cookbook notebook "latency optimization on the Claude API". The other tries out changes that reduce waiting on the Claude API with no loss of output quality; it is the Claude Code command `/claude-api latency-optimize`, from the Claude API skill.